**Which fallback failures surface as errors**

Code that sets `fallbacks` on a Claude API request sees two outcomes when the fallback model fails. If a server error strikes after that model's attempt is under way, the application gets the error, just as a direct request would. If the model is rate limited or overloaded, the application gets the earlier model's refusal, and the 429 or 529 stays hidden. This split is how server-side fallback, the beta feature that retries refusals on another model, reports failures.